If default pull request attribution returns in Claude Code after you customize only the commit text, even though `includeCoAuthoredBy` is `false`, the behavior is expected. That deprecated Boolean stops counting once `attribution.commit` or `attribution.pr` has a value. From then on, whichever of the two you didn't set uses Claude Code's default wording. To remove the pull request text in this situation, set `attribution.pr` to an empty string.